**We deployed an updated tool schema while conversations were in progress, and some follow-up requests now return 400. The model has preserved thinking. What happened?**

The edit probably invalidated the thinking blocks in those conversations. On models with preserved thinking, editing the tools, the system prompt or an earlier message invalidates the thinking blocks that come after the edit. A Claude API request that sends those blocks back can get a 400 error. Modifying a tool definition, as you did, is one trigger, and adding the web search tool is another.

To avoid the error, leave the earlier content as it is and change tools or instructions by appending a message to the conversation.